"Delete a customer's user profile" is a five-step Claude Platform procedure for an Enterprise Frontier Safeguards (EFS) customer whose profile has a linked workspace:

1. Stop all requests carrying the user profile ID, have the customer respond to open Safety Cases, and wait until they close.
2. Download needed files and results, and delete those that must be erased.
3. Archive each linked workspace, which can't be undone and detaches its bucket.
4. Wait 3 hours if a bucket was attached.
5. Send the delete request.